**Getting a production-ready prompt from a task description**

A developer who wants a production-ready prompt template can have Claude draft one from a plain description of the goal. Claude takes that description and builds the template with prompt engineering techniques, chain-of-thought reasoning among them. Anthropic introduced this capability on May 20, 2024, as the prompt generator in the Anthropic Console, its developer console.